Each time Kenji tweaks a Claude Tag network rule, his tooling rebuilds the complete rule and resends every field, because he fears that anything omitted will be wiped. Today he only needs to change a port.

That rebuilding is unnecessary. The Claude API's beta Update Bundle Domain endpoint, which edits a Bundle's network rule (a Bundle Domain), works as a partial update. Both body parameters, `action` and `match`, are optional. Whatever he leaves out stays as it was, and this holds for fields nested inside `match` as well. Posting this body to `/v1/organizations/claude_tag/bundles/{bundle_id}/domains/{domain_id}` touches the ports alone:

```json
{"match": {"ports": [8443]}}
```

The hosts, methods, path patterns and action are unchanged. Kenji has one exception to build into his tooling: a request that changes `action` must also send `ports`, `methods`, and `path_patterns`.